An amateur observatory points its telescope by having Claude call `slew_to`. The developer pasted a paragraph of formatting rules into the prompt and checks each reply with regular expressions, hoping to approximate a formal description of valid arguments.

The Claude API can build that description from the tool's own schema. When a tool has `strict: true`, a feature called strict tool use, the API compiles its `input_schema` into a grammar, using the same pipeline as structured outputs, the feature that returns validated JSON responses. Parameters are guaranteed to be type-safe when the stop reason is `tool_use`. This definition goes in the `tools` list of a Python SDK request to `claude-opus-5-6`:

```python
{
    "name": "slew_to",
    "strict": True,
    "input_schema": {
        "type": "object",
        "properties": {
            "target": {"type": "string"},
            "exposure_seconds": {"type": "integer"},
        },
        "required": ["target", "exposure_seconds"],
        "additionalProperties": False,
    },
}
```